An html-plan page, the HTML plan generated by the html-plan community plugin, gives every decision a number. It also has a button at the bottom with a label such as "3 to answer". Pressing that button takes the reader to the next decision that they have not yet opened. The button works alongside the plan's tree of claims, which is otherwise opened one level at a time.